**Skipping the detour through Marketplace**

Each time a developer at a dive shop resumes work on her trip-briefing generator, she searches Google Cloud Marketplace for the listing she bought and clicks **Manage on Console** to reach the page she wants. It works, but it takes several clicks more than it should.

After subscribing to Claude Models on Google Cloud (Anthropic managed), she can open the Claude page in the Google Cloud console directly:

```
https://console.cloud.google.com/agent-platform/claude-platform
```

Two selections follow. She first selects her project, and then she selects **Anthropic managed**. This page is where she can enable the required services, click **Activate** to set up the Anthropic organization and, once that organization is active, click **Open Claude Console**.